A furniture retailer runs a self-hosted Claude Managed Agents server with Docker Compose on one cloud virtual machine. Its agents write product descriptions from catalog photos, and the team wants those photos kept in a cloud bucket. The machine already has a cloud role, so letting the server use that role looks like the shortest path.

The Files API fits the goal: clients upload an image or document once and refer to it by ID. On self-hosted servers it is in preview and stays off until the operator provides a file store, which is a bucket or, for servers on one host, a directory. On Docker Compose, a bucket needs its own credential. The team should pass that credential to the server instead of relying on the host's cloud role, and give only this deployment access to the bucket.